**Security Center off by default for HIPAA-ready orgs, correct?**

Correct. Anthropic's changelog announcement for Claude Enterprise states that Security Center is off by default for HIPAA-ready organizations. Security Center is the page that shows where an organization's security settings stand for chat, Cowork, and Claude Code, and although it is generally available on Claude Enterprise, a HIPAA-ready organization starts with it turned off. Keep in mind, too, that Security Center is guidance based on Anthropic's configuration best practices. It is not a certification or a guarantee of compliance with any law or standard.